`service.name` is an OpenTelemetry resource attribute on the metrics and events that Claude Code exports, and its default depends on where the session runs. Terminal sessions report `claude-code`. Sessions started from the Code tab in the Claude Desktop app report `claude-code-desktop`, whether they are local, SSH or WSL sessions. A collector pipeline or dashboard filtered on `service.name = claude-code` needs `claude-code-desktop` added to that filter before it captures Code tab telemetry.